**How to dispatch on `stop_reason` with the Anthropic Python SDK**

A Claude Messages API response states why Claude stopped generating in its `stop_reason` field. Read that field on every response before you use the content. In Python, a `match` statement keeps the logic in one place:

```python
def handle_response(response):
    match response.stop_reason:
        case "tool_use":
            return handle_tool_use(response)
        case "max_tokens":
            return handle_truncation(response)
        case "model_context_window_exceeded":
            return handle_context_limit(response)
        case "pause_turn":
            return handle_pause(response)
        case "refusal":
            return handle_refusal(response)
        case _:
            return next(
                (block.text for block in response.content if block.type == "text"),
                "",
            )
```

The `handle_*` names stand for functions that you write yourself. The final case catches `end_turn` and anything unlisted, and it returns the first text block, or an empty string when no text block exists.

1. **Fill in the two truncation handlers.** Both `max_tokens` and `model_context_window_exceeded` mean the output was cut short. Add a visible note to the text, such as "[Response truncated due to max_tokens limit]" or "[Response truncated due to context window limit]", or continue generating from the point where it stopped.
2. **Fill in `handle_pause`.** A `pause_turn` appears when server tools such as web search exhaust the server-side sampling loop's iteration limit, which is 10 by default. Put the response's content, unmodified, into your messages as an `assistant` message and send the request again.
3. **Check the default case against your features.** It passes any unnamed value as a finished answer. With structured outputs or strict tools, add `case "schema_enforcement_failed":` so that a schema mismatch is not accepted.

Requests that enable Resumable Messages (beta) follow that feature's own steps for `max_tokens`, `tool_use`, `pause_turn`, `refusal` and `model_context_window_exceeded`.